**The `drop_block` and `error` outcomes**

`drop_block` means the reasoning after an edit point is lost; `error` means the request fails. One of these two results follows when a Claude API integration rewrites earlier turns between requests on a model with preserved thinking, for instance Claude Fable 5.2 or Sonnet 5.5. Preserved thinking is the check that compares each replayed `thinking` block's `signature` with the conversation as sent, and a rewritten turn makes the blocks after it fail that comparison.